`/phone/users/{userId}/outbound_caller_id/customized_numbers` is the Zoom Phone API path for a user's customized outbound caller ID phone numbers. It appears under the Users tag in the Phone reference of the partner-built Zoom plugin for Claude, with three methods. `GET` lists the phone numbers, `POST` adds phone numbers, and `DELETE` removes them.

```
GET    /phone/users/{userId}/outbound_caller_id/customized_numbers   listUserCustomizeOutboundCallerNumbers
POST   /phone/users/{userId}/outbound_caller_id/customized_numbers   addUserOutboundCallerNumbers
DELETE /phone/users/{userId}/outbound_caller_id/customized_numbers   deleteUserOutboundCallerNumbers
```